Two developers ask Claude Code, running inside the sandbox runtime (`@anthropic-ai/sandbox-runtime`, beta research preview), to `git clone` a dependency into a subfolder mid-session. Nadia is on macOS and Leo is on Linux. Are paths like `.git/hooks` in the new clone protected by the runtime's built-in write denies?

For Nadia, yes. On macOS the denies are evaluated at the moment of each write, so nested files and repositories created during the session fall under them.

For Leo, no. Linux and WSL2 assemble the deny list a single time, at launch. The project root is reliably covered, and nested copies already present get a best-effort shallow scan, detailed under `mandatoryDenySearchDepth` in the package README. Anything made afterward, through `git init`, `git clone`, or scaffolding, is not covered. After unattended runs, Leo should review what the session created.